**A colleague says we can escape the Always allow restriction on Claude's Microsoft 365 connector by removing it and adding it back. True?**

Usually not. On Team and Enterprise plans, the limit keeps users from choosing Always allow for 11 Outlook, Calendar, and Teams tools. The exemption covers organizations that added the connector for the first time after November 9, 2026, and reinstalling usually keeps your original install date, so it usually changes nothing. In an exempt organization, admins can set each of those tools to Always allow, Always ask, or Blocked, and once a tool is on Always allow, each user can choose Always allow for it. If HIPAA is enabled, adding the connector for the first time doesn't end the limit.